**Comparison: Lookup Tools and Action Tools in the Sonos Plugin for Claude**

The Sonos plugin, listed at claude.com/marketplace/plugins/sonos-mcp, is described as a way to control a Sonos system directly from Claude while staying in the conversation. Its listing names 24 tools. Going by their names, many of them fall on one of two sides: lookup tools that begin with `get_`, and action tools that begin with a verb such as `play_` or `adjust_`.

| Topic | Lookup tool | Action tool |
|---|---|---|
| Volume of one speaker | `get_player_volume` | `adjust_player_volume` |
| Volume of a group | `get_group_volume` | `adjust_group_volume` |
| Sonos favorites | `get_sonos_favorites` | `play_sonos_favorite` |
| Sonos playlists | `get_sonos_playlists` | `play_sonos_playlist` |

The two volume rows mirror the listing's statement that volume and mute can be set on a speaker or on a group.

Other tools have no partner with a matching name. On the lookup side, these include `get_registered_music_services`, `get_shuffle_repeat_crossfade` and `get_night_sound_and_speech_enhancement`. Shuffle, repeat, crossfade, night sound and speech enhancement appear in the tool list only under `get_` names.

On the action side, the playback tools continue beyond the two in the table. The Sonos listing also includes `play_album`, `play_artist`, `play_track`, `play_playlist`, `play_radio`, `play_station` and `play_player_line_in`, together with `pause`. That makes nine tools with the `play_` prefix.